Elena works on a very large codebase in her editor. She wants to point the chat assistant at five files and a folder she has already selected in the file tree, without typing each name, and she finds that searching for files by name in the chat is slow.

The VS Code extension in Claude Code 2.1.327 addresses both. It added "Claude Code: Add to Chat" to the Explorer's right-click menu. Elena selects the files and folders, right-clicks and chooses that item, which @-mentions the selection in the chat. An @-mention is a reference to a file or folder written with `@`.

The release also improved @-mention file search speed in large workspaces, on the condition that `rg` is on her `PATH`. Results now rank much as they do in the terminal. The search has less tolerance for typos, so Elena needs to type names more accurately.